**What is lost when a Slack Grid changes Claude organizations**

Handing a Slack Enterprise Grid from one Claude organization to another costs Claude-side data in all the workspaces the Grid's pairing covered, while Claude's earlier messages remain visible in Slack. The deletion happens at a step that has to come first in Claude Tag. Before the new organization can pair, an Owner in the current one must disconnect the Grid-wide pairing.